**Q: Quick check: for the Zoom Meeting SDK, `zak` is the input that comes up when I start a meeting as host, correct?**

Correct. The Zoom plugin's Meeting SDK forum-questions reference, in Anthropic's knowledge-work-plugins repository, lists `zak` with the condition "if starting as host", as opposed to joining as a participant. The full set of auth inputs it names is `sdkKey`, `sdkSecret`, `meetingNumber`, `role`, `zak` and `passcode`. One other input carries a condition: `sdkSecret` is marked server only, so it stays on your backend. Taking stock of which of these six values you have is one of the routing questions the reference says to ask first about a Meeting SDK problem.